**Did the agent save its results only because it was warned?**

An agent built on Claude Opus 5.5 or Claude Sonnet 5 was warned whenever its tool results were about to be cleared. After a move to Claude Opus 5.6 that warning no longer comes, so behavior that depended on it needs checking. Watch whether the agent stores important results early enough, for instance with the memory tool. Where it doesn't, take the tools that produce those results and list them in `exclude_tools`, an option of context editing (beta), the feature that does the clearing.